Managing, optimizing and reporting on ads across eight platforms is the stated job of one plugin on claude.com's Claude marketplace. Those eight are Google Ads, Meta, TikTok Ads, LinkedIn, Amazon, Bing, Walmart and ChatGPT Ads, with Google Analytics (GA4) and Search Console covered as well. The plugin is called Adspirer Ads & Performance Marketing Agent, and its marketplace entry classes it as an agent for pay-per-click (PPC) advertising, paid social and retail media.